**Briefing for administrators: redesigned Claude projects on Team and Enterprise**

**Status.** Anthropic announced on November 30, 2026, that the redesigned Claude projects are in beta on Team and Enterprise plans. A project gives a member a single conversation for work that would otherwise need several chats, ranging from research and documents to code.

**Eligibility.** Some organizations can't use the redesigned projects. Anthropic's list, which is not exhaustive, includes organizations with any of the following:

- the HIPAA-ready configuration
- zero data retention (Claude Code included)
- customer-managed encryption keys
- some custom data retention settings
- access through a third-party provider, such as Amazon Bedrock

**Enabling.** Owners control access. As the Project coordinator setting rolls out, they can turn projects on in Organization settings > Projects. Members can then open Projects in the sidebar, on the web or in the Claude desktop or mobile app, and select New project.

**Usage and billing.** A project uses plan limits faster than a single chat does. Billing follows the place where the project was created: one created from the Chat tab is billed as Cowork, and one created from the Code tab is billed as Claude Code. Prices don't change on either plan.

**Tags (Enterprise).** Project tags are in beta on Enterprise. A tag, such as a cost code, can be added to a new project by the member who created it, with some limits. Projects that are upgraded after November 30 keep their tags.